A graduate student named Tunde tightened his sandbox rules, made a mistake that OpenShell rejected, and corrected it. He then sent his stalled agent a follow-up message and got a 400 error back.

That response is expected in the OpenShell self-hosted sandbox demo for Claude Managed Agents in anthropics/claude-quickstarts. The rejected policy made the host script `on-work.sh` exit non-zero, so the `ant beta:worker poll` poller stopped that work item with no retry. The Managed Agents session was left waiting on its tool call, and a session in that state rejects a new `user.message` with a 400.

Resending the message is not the way out. The remedy has two steps: fix whatever made `on-work.sh` fail, which in Tunde's case was the policy, and then create a new session for the work.